# Reading one MCP session line by line (Python SDK)

This script talks to a local Model Context Protocol (MCP) server over stdio and passes two of its offerings, tools and a prompt, to `claude-opus-5-6`. It needs `pip install "anthropic[mcp]"` on Python 3.10 or later.

```python
import asyncio

from anthropic import AsyncAnthropic
from anthropic.lib.tools.mcp import async_mcp_tool, mcp_message
from mcp import ClientSession
from mcp.client.stdio import StdioServerParameters, stdio_client

client = AsyncAnthropic()


async def main() -> None:
    server_params = StdioServerParameters(command="mcp-server")
    async with stdio_client(server_params) as (read, write):
        async with ClientSession(read, write) as mcp_client:
            await mcp_client.initialize()  # 1

            tools_result = await mcp_client.list_tools()  # 2
            runner = client.beta.messages.tool_runner(
                model="claude-opus-5-6",
                max_tokens=1024,
                messages=[{"role": "user", "content": "What tools do you have available?"}],
                tools=[async_mcp_tool(tool, mcp_client) for tool in tools_result.tools],  # 3
            )
            print(await runner.until_done())  # 4

            prompt = await mcp_client.get_prompt(name="my-prompt")  # 5
            response = await client.beta.messages.create(
                model="claude-opus-5-6",
                max_tokens=1024,
                messages=[mcp_message(message) for message in prompt.messages],  # 6
            )
            print(response)


asyncio.run(main())
```

1. The `ClientSession`, built from the stdio `read` and `write` streams, is your own MCP client. It is initialized first.
2. `list_tools()` returns the server's tools in MCP types.
3. `async_mcp_tool` takes one tool plus the session and produces a Claude API tool. The tool runner is the SDK component that executes tools automatically, so you write no execution loop.
4. Awaiting `until_done()` gives the final message.
5. `get_prompt` fetches an MCP prompt by name.
6. `mcp_message` rewrites each prompt message in Claude API message format.

Steps 3 and 6 are conversions, and conversions can fail. When the Claude API does not support an MCP value, for instance its content type, its MIME type, or a resource link, the helpers raise `UnsupportedMCPValueError`. Java and C# throw `AnthropicInvalidDataException` for the same condition, and Go returns `UnsupportedValueError` as an error value.